**Q: I've kept books in Xero for years. I assume the duplicate check in the Small Business plugin's month-end-prep skill just compares bank lines. Is that right?**

No. Anthropic's month-end-prep skill tells Claude to scan what each ledger actually holds, and in Xero a bill keyed twice produces two unpaid documents and no bank line. The scan therefore covers bills and invoices rather than bank lines. It looks for the same contact and the same total within 5 days, with both documents unpaid or one paid inside that window.

Zoho Books follows the same shape, with invoices and expenses scanned as documents. In QuickBooks the scan runs over the transaction list, and split rows are grouped by transaction id first.